**We hit our smart reports cap mid-month. Is it a rolling 30-day window, and can we get more sooner?**

It isn't a rolling window. The limit for smart reports on Claude Enterprise, up to 10 reports per organization each month at no charge, resets on the first day of the next calendar month. An organization that uses up its reports on March 12, for instance, gets its reset on April 1. The smart reports page displays the reset date. Until the reset, nobody in your organization can create a new report. If you need more before that date, get in touch with your account team.